The `stream` subcommand of `ant beta:sessions:events`, in Anthropic's `ant` CLI, delivers only those events of a Claude Managed Agents session (beta) that are emitted after the stream opens. Earlier events never appear on it. The command also prints nothing on connecting, so a script has no signal that the stream is ready. Scripts therefore open the stream, pause, and then send the kickoff, meaning the first user message:

```sh
exec {stream}< <(ant beta:sessions:events stream --session-id "$SID" --format jsonl)
sleep 1
ant beta:sessions:events send --session-id "$SID" \
  --event '{type: user.message, content: [{type: text, text: "Summarize X"}]}'
```

Skipping the pause risks missing an event sent too soon.